**Q: Claude flagged a line in my PR and I'm skeptical. Can I see its reasoning, or do I just have to take its word?**

Look on the finding for a collapsed section labeled **Why this was flagged**. Expanding it shows two things: why Claude raised the issue, and how it verified the problem.

In Code Review, the managed service where Claude reviews GitHub pull requests, this section is attached to a finding when the review recorded its reasoning. That condition matters, because you shouldn't count on finding it under every comment. Where it is present it starts out collapsed, so open it before deciding whether to fix the code, reply with a disagreement, or resolve the thread.